**Q: New to Claude connectors. I just want to ask about drug targets from my own account. How do I link Open Targets?**

As an individual Claude user, you need three steps to set up the Open Targets connector, which lets Claude access the Open Targets Platform's data on drug targets and their disease associations:

1. Go to Settings > Connectors.
2. Find "Open Targets".
3. Click "Connect".

The button to look for is "Connect". The "Add to your team" button belongs to a separate flow that Organization Owners on Team and Enterprise plans follow under Admin settings > Connectors. Once connected, try a question such as "Are there known safety events associated with targeting PTGS2?"